By default, a self-hosted worker for Claude Managed Agents (beta) finishes with a session after 60 idle seconds, while workers launched by the `cma-sandboxes` Helm chart wait 30 minutes. Where you adjust the limit depends on how the worker runs. An SDK `EnvironmentWorker` takes `max_idle` in Python, `maxIdleMs` in TypeScript and `MaxIdle` in Go. A chart deployment uses the chart's `sandbox.idleTimeout` setting. The `ant` CLI worker takes `--max-idle`; when `ant beta:worker poll` has an `--on-work` script, it ignores the flag, so pass it to the `ant beta:worker run` command that the script starts.